**Code review question: a teammate replaced our one-line `.system(...)` call with a whole list of text blocks "for caching." Is that really necessary in the Claude Java SDK?**

Your teammate is right. Prompt caching on the Claude API is requested with a cache control marker, which the Java SDK represents as `CacheControlEphemeral`. The `.system(String)` overload accepts only a bare string and cannot carry that marker. To cache a system prompt, build it as a `TextBlockParam`, attach the marker to the block, and hand a list of blocks to `.systemOfTextBlockParams(...)` on `MessageCreateParams.builder()`:

```java
import com.anthropic.models.messages.TextBlockParam;
import com.anthropic.models.messages.CacheControlEphemeral;

.systemOfTextBlockParams(List.of(
    TextBlockParam.builder()
        .text(longSystemPrompt)
        .cacheControl(CacheControlEphemeral.builder().build())
        .build()))
```

A single block still goes inside `List.of(...)`, since the method takes a list.